Where should a cost review of a podcast show-notes generator begin? Its developer, working on the Claude API, plans to tighten every sentence in the prompt and remove the polite phrasing.

Word trimming should come second. The first pass looks for action-triggering instructions, which are lines that make the app perform redundant steps such as repeat lookups or needless tool calls. In measured benchmark evals, "verify twice" added 48% to per-case cost and "be maximally thorough" added 39%. Together those two cost roughly twice as much as all the other measured cost-adding patterns combined.

For the show-notes prompt, the order is to read each instruction, ask which actions it causes, flag those that repeat work, and test their removal on the app's own eval. Shortening the remaining text follows once that audit is done.